**Server-side rasterization of PDF pages for Claude**

Rasterization is the conversion of a page into a pixel image. With PDF support on the Claude API it happens server-side, at dimensions that the developer does not control. As a result, coordinates that Claude returns for a PDF can't be reliably mapped back onto the page. The workaround is to rasterize the pages into images in one's own code and apply the pre-resize approach, which means sizing each image before upload to what Claude will process.